**Checking that an agent reaches an MCP server as itself**

To prove that an agent in Claude Managed Agents can use an MCP server through a beta workload authorization grant (`wag` credential), make it call a tool. With a ticket server, for example, ask the session something that only a ticket tool can answer. Approve the call when approval is required. Where the server offers logs or a dashboard, they should attribute the call to the intended agent. On the session side, success shows up as the tool's output inside an `agent.mcp_tool_result` event.